**Exit status 1 with Claude Code data left behind on Windows**

A Windows user whose `~/.claude` is linked to a network share may see Claude Code data stay where it is, along with exit status 1 and a list of items to delete manually. That outcome applied to a few setups, the network share being one example, and it dated from version 2.1.345 on December 10, 2026. The command that behaves this way is `claude purge`.